**Bundling templates and scripts with a Claude Code workflow**

Under Claude Code's legacy `.claude/commands/` format, all material had to be written into the prompt, because that format allowed only a single flat file. A workflow that needs a template for Claude to complete, a sample output demonstrating the format, or a script for Claude to run can keep those items as separate files next to `SKILL.md`. That is possible because a skill is structured as a directory.